A developer adapting a funding slide template for his bank needs the exact shades, so that his version matches the original look.

The S&P Global plugin's funding-digest skill calls its palette "Monochrome Executive" and assigns each hex value a role:

- `FFFFFF` (white) is the slide background.
- `1A1A1A` (near-black) fills the header bar and is the primary text color for body text, stat numbers and takeaways.
- `6B6B6B` (medium gray) is for secondary text: labels, captions, footer and date stamps.
- `D0D0D0` (light gray) draws borders and dividers, including card outlines and table borders.
- `F5F5F5` (off-white) fills the stat cards and alternating table rows.
- `2B5797` (muted blue) colors the Capital IQ deal links in the table.

That muted blue is reserved for the links and is the only blue on the slide, so the developer should not reuse it for headings or lines.